A developer at a marketplace for used equipment deletes a review response from the company's Claude storage bucket, then lists object versions and finds it still there. A colleague, meanwhile, wants to see what a case looked like before it was replaced.

Both follow from how an Enterprise Frontier Safeguards (EFS) bucket treats review files, meaning cases, summaries, notices and the company's responses. When one expires, is replaced or is deleted, it remains as a noncurrent S3 version. That version lasts for `review_expiry_days`, the Terraform variable that sets review file lifetime (2555 days by default), counted over again. Summaries are the exception, keeping their noncurrent version for 3 days at most.

So the colleague can still read the case's earlier versions. For the developer, immediate removal requires deleting all versions of the file.